# Where thinking titles are available: questions and answers

Thinking titles are short status lines that stream while Claude thinks. A streamed Messages API request gets them by setting `thinking.display` to `"titles"` and sending the beta header `thinking-display-titles-2026-12-01`.

**Which platforms offer them?**
They are in beta on the Claude API, Amazon Bedrock, Claude Platform on AWS, Microsoft Foundry, and both the Anthropic managed and Google managed forms of Claude Models on Google Cloud.

**Is there a catch on Bedrock?**
There is one on the `bedrock-runtime` endpoint. Claude 4.6 and earlier models, such as Claude Opus 4.6, Claude Sonnet 4.6, Claude Opus 4.5 and Claude Haiku 4.5, might answer the header with a 400 error there. If yours does, leave the header off and pick another display value.

**Which models and thinking modes qualify?**
Claude 4 and later models do, whether the request uses adaptive thinking or extended thinking.

**Can a Managed Agents agent produce titles?**
No. Agents lack a `thinking` field, which leaves nowhere to set a display value. Session events are the way to track an agent's progress.

**Do titles work with zero data retention (ZDR)?**
They are ZDR eligible, and restrictions apply to Covered Models.

**Does the same hold for HIPAA readiness?**
It does not. Titles aren't eligible, and a HIPAA-enabled organization gets a 400 error on any request bearing the titles header. Those organizations omit the header and use a display value other than `"titles"`.